Keeping pull request authors away from admin tokens is the reason to pin a GitHub Actions `org:admin` rule on Claude Platform to a protected branch. A wildcard such as `repo:my-org/my-repo:*` covers `pull_request` runs too, even those started from forks, so opening a pull request is enough to mint the token. The field to set on the Workload Identity Federation rule is `subject_prefix`. A value like `repo:my-org/my-repo:ref:refs/heads/main` has no final `*` and is therefore compared exactly.